**Adaptive thinking and the number of tool calls**

Adaptive thinking, a form of thinking on the Claude API, can be combined with tool use. The combination covers a single tool call, and it covers several tool calls as well. In both cases the application has to pass thinking blocks, which hold Claude's reasoning, back correctly. Anthropic's cookbook entry "Use thinking with tools" treats the one-call case and the several-call case together.